Six topics, taken in sequence, make up the interview through which a clinic's supervising attorney configures Anthropic's legal-clinic plugin for one area of practice. The sequence runs practice area → intake questions → pedagogy posture → review gates → cross-plugin checks → local rules, where the pedagogy posture is one of assist, guide or teach. The skill that walks the supervisor through them is `/legal-clinic:build-guide`, from the claude-for-legal GitHub repository.